**Troubleshooting: App Attest does not authenticate in the Simulator**

*Symptom.* A Swift app for iOS passes its client ID (`clid_...`) to `.appAttest(clientID:)` and calls the Claude API successfully on a physical iPhone. The same app cannot authenticate when run in the Simulator.

*Cause.* App Attest is the method in which Apple's attestation service vouches that an installation is a genuine, unmodified build, after which Anthropic grants the device a short-lived token. The Simulator cannot perform it, and neither can hardware without a Secure Enclave. A physical device is required.

*Fix.* Switch methods for Simulator work. App Attest is one of several ways to authenticate on Claude Platform, alongside API keys, Workload Identity Federation and CLI sign-in. For Simulator development, the one to use is an API key. Builds that run on real devices keep App Attest, so the released app carries no key.

*What not to change.* Writing custom code around Apple's `DCAppAttestService` will not help. App Attest is set up through Anthropic's Claude for Foundation Models Swift package, the library for Apple Foundation Models, and that package already runs the challenge, attestation and token exchange automatically. It is in beta and requires the OS 27 betas.

*If a physical device also fails.* Check these conditions:

- The app target has the **App Attest** capability under **Signing & Capabilities** in Xcode.
- Requests go to `api.anthropic.com`, the only destination where App Attest authentication is available.
- The billed workspace does not have Anthropic Human Review turned off.
- The app integration, the app's registration in the Claude Console, has not been revoked. Revocation is permanent, so restoring access takes a new integration and an app update with its client ID.